A 1M token context window was offered in beta on Claude Sonnet 4 and Claude Sonnet 4.5 before it reached Claude Opus 4.6, also in beta, on February 5, 2026. At that time, long context pricing applied to requests exceeding 200k input tokens. Claude Sonnet 4.6 supported the same window in beta when it launched on February 17, 2026. The beta ended for Opus 4.6 and Sonnet 4.6 on March 13, 2026, at standard pricing.